A furniture retailer's assembly helper copied its model setting from another team's project, which writes long internal design reports. The prompt works well, yet customers kneeling on the floor with a hex key in hand find the answers slow. Nobody ever asked whether the borrowed model suited the job.

Revisiting that choice is one of the most direct ways to cut latency on the Claude API, meaning the time a model needs to process a prompt and generate its output. Anthropic's models differ in capabilities and in performance characteristics, so a model chosen for one product may not match another.

The developer should write down what this use case requires on two counts, how fast replies must come and how good they must be, and pick the model that best fits both. If speed turns out to be critical, Claude Haiku 5.5 offers the fastest response times while maintaining high intelligence.